Paying for revision rounds that never converge is a failure pattern to watch for with Outcomes, the grade-and-revise feature in the Claude Managed Agents beta. It happens when the writer agent is unable to act on what the grader tells it. The visible sign has two parts: the grader keeps reporting one kind of problem pass after pass, and all of your runs end by hitting the limit set with `max_iterations` in the `user.define_outcome` event.